**Q: Fast mode plus `fallbacks`: error or silent downgrade when the backup model has no fast mode?**

That depends on where `speed: "fast"` appears. In the Claude API's server-side fallback beta, writing it on a `fallbacks` entry for a model without fast mode returns a 400 error. It's one case of a general rule: an invalid value on a supported entry field is rejected.

If `speed: "fast"` sits only on the top-level request and the fallback model inherits it, the attempt runs at standard speed when that model doesn't support it. This holds under both `server-side-fallback-2026-07-01` and `server-side-fallback-2026-06-01`. For a backup model with no fast mode, leave `speed` off its entry.